An IT technician at a community college has built a sample Windows program that joins a Zoom video session. He wants to point it at his own session and display name without editing C++.

The Zoom plugin's session join example for the Zoom Video SDK on Windows (anthropics/knowledge-work-plugins) loads its settings from a file named `config.json`. The file has four keys: `jwt`, the JWT token used to join; `session_name`; `password`; and `user_name`.

```json
{
  "jwt": "eyJhbGciOiJIUzI1NiIsInR5cCI6IkpXVCJ9...",
  "session_name": "my-session",
  "password": "",
  "user_name": "Bot"
}
```

Those values are sample placeholders, so he substitutes his own. In the example code, a missing `password` defaults to an empty string and a missing `user_name` defaults to `Bot`. If the file cannot be opened, the program reports that and exits.